# Walkthrough: following the tokens through one `get_weather` round trip

This Python SDK request gives Claude Opus 5.6 a client tool, meaning a function that your application runs.

```python
client = anthropic.Anthropic()
tools = [{
    "name": "get_weather",
    "description": "Get the current weather for a given location.",
    "input_schema": {
        "type": "object",
        "properties": {"location": {"type": "string"}},
        "required": ["location"],
    },
}]
response = client.messages.create(
    model="claude-opus-5-6",
    max_tokens=4096,
    tools=tools,
    messages=[{"role": "user", "content": "What's the weather in San Francisco?"}],
)
```

**First request.** Beyond the user's question, the `tools` parameter contributes tokens for the name, the description and the schema. The Claude API also includes, automatically, a special system prompt that enables tool use. Your code never writes that prompt, yet its tokens are part of the request's total cost. The amount depends on the model and on `tool_choice`.

**First response.** When Claude calls the tool, the response contains a `tool_use` block, the structured call that your code runs. That block consists of tokens too.

**Second request.** Your application performs the lookup and returns the outcome in a `tool_result` block, whose tokens count in the request. A `tool_use` block that appears in a request counts there as well, since these blocks add tokens in both requests and responses.

**What you can observe.** Each response carries `usage` metrics with the input token count and the output token count, as any Claude API response does.

Because `get_weather` is a client-side tool, both requests are priced like ordinary Claude API requests, on tokens alone. A server-side tool, which Anthropic runs, can bring additional charges based on its usage.